# Errors printed by the program that launches Claude Code

Claude Code is often started by another program, called a wrapper: an IDE extension such as the VS Code extension, or an application built on the Agent SDK. Wrapper and IDE errors are messages from that launching program, not from Claude Code itself. The three below each mark a different stage of the launch.

**The executable can't be found.** On Windows, the VS Code extension shows `Could not locate the Claude CLI on PATH` when three conditions hold together: you open Claude Code in the integrated terminal, that terminal's shell is PowerShell, and the installed `claude` executable isn't on the PATH the extension checks. Until it finds `claude` there, the extension declines to launch Claude Code.

**The process starts but isn't ready in time.** `Subprocess initialization did not complete within 60000ms` describes a Claude Code process, launched by the VS Code extension or an Agent SDK application, that failed to report readiness before the time limit. The extension or application then stopped the process. Any one of slow plugins, MCP servers, hooks, disks, or network can be responsible.

**The process exits with a failure.** The wrapper reports a non-zero exit of the underlying `claude` process like this:

```text
Error: Claude Code process exited with code 1
```

The number alone doesn't identify what broke. The actual error is in the output that the `claude` process wrote. A wrapper that captured some of that output appends it to the message, and otherwise it stays in the wrapper's logs.